The "defender's loop," as shown in Anthropic's December 18, 2026 article "Seven security projects for defenders to start now," is a one-time investment in a threat model and a sandbox that supports a repeating cycle of discovery, verification, triage, and patching. The same article says AI can help at each stage of patching by deduplicating and validating findings, writing the missing tests, and proposing fixes. Teams are advised to begin with low-risk systems, measure how often the fixes hold, and widen the scope as the evidence supports it.